To create an address book through the Zoom Contact Center API, a client sends POST to `/contact_center/address_books`, the operation with ID `createAddressBook`. Retrieving the list of address books uses GET on the same path and is named `listAddressBooks`. Once a book's ID is known, it can be fetched with GET, changed with PATCH or deleted with DELETE at `/contact_center/address_books/{addressBookId}`. The Zoom plugin for Claude lists these operations under the Address Books tag of `contact-center.md`.